**Bedrock ID for Opus 4.8? I assumed `claude-opus-4-8` works everywhere.**

Amazon Bedrock uses prefixed IDs for Claude Opus 4.8, and there are two of them, depending on which Bedrock option you use:

```
Amazon Bedrock:                    anthropic.claude-opus-4-8
Amazon Bedrock (bedrock-runtime):  global.anthropic.claude-opus-4-8
```

The first adds `anthropic.` to the name, and the bedrock-runtime form puts `global.` in front of that. The unprefixed `claude-opus-4-8` is the ID on the Claude API, Microsoft Foundry, Claude Platform on AWS and Claude Models on Google Cloud. If your code targets several platforms, check which of the two Bedrock options you are on before choosing the string.